Sending a message while an auto-review is still running in Claude Science means Claude won't fix the problems the review turns up. Auto-review is the automatic check of Claude's work after an analysis that ran code, and a line beneath Claude's answer reports how far it has progressed and how it ended. To get the latest review's findings fixed, the user goes to that line and selects **Fix all**.